Adaptive thinking is the thinking mode to use for `xhigh` or `max` effort on Claude Opus 5, Claude Sonnet 5.5 and Claude Haiku 5.5. In the Claude API, a request enables it by leaving out the `thinking` parameter or by sending this value for `thinking`:

```json
{"type": "adaptive"}
```

Turning thinking off on these models limits `output_config.effort` to `high` or lower, so a request that needs either of the two higher levels should use adaptive thinking in place of thinking off.